A version of "Finishing work", the system prompt text that urges Claude Fable 5.2 to persist, was evaluated by replaying recorded sessions from an agentic coding product at `medium` effort. Anthropic found that about half as many sessions ended with unfinished work that could have been continued, while output tokens rose about 30 percent. Most endings that ask permission or offer to continue disappeared. Endings in which the model lists what remains and then stops were not removed.